One expired vendor login has to come out of the collection that a print-on-demand shop's fulfillment agent uses. The developer grants the cleanup role "delete" and "archive" rights on the collection, and removal of the login still fails.

The collection is a Claude Managed Agents vault on Claude Platform on AWS, and each login is a credential inside it. `ArchiveVault` (`POST /v1/vaults/{id}/archive`) and `DeleteVault` (`DELETE /v1/vaults/{id}`) act on the whole vault only. Changes to credentials fall under `UpdateVault`:

```text
POST   /v1/vaults/{id}/credentials
POST   /v1/vaults/{id}/credentials/{id}
POST   /v1/vaults/{id}/credentials/{id}/archive
DELETE /v1/vaults/{id}/credentials/{id}
```

The fix is to allow `aws-external-anthropic:UpdateVault` in the role's IAM policy. `ArchiveVault` and `DeleteVault` can be dropped from it, because this role never retires an entire vault.